`enabled = false` belongs in the first of the two Terraform applies that remove a Slack channel from Claude Tag. The Claude Tag API (beta, Claude Enterprise organizations only) usually refuses a removal while Claude is on in the channel, including when Claude is on through inheritance. Set it together with `deletion_protection = false`:

```hcl
resource "anthropic_beta_claude_tag_slack_channel" "incidents" {
  deletion_protection = false

  slack = {
    workspace_id = "T01ABCD2EFG"
    channel_id   = "C0123456789"
  }

  settings = {
    enabled = false
  }
}
```

A restricted compliance configuration is the exception: removal works there with Claude on, so leave `enabled` unchanged.